**Extra sandbox container for file copying**

Kubernetes sandbox pods in self-hosted Claude Managed Agents gain one more container when file copying is used. This container, built as the `cma-filesync` image, copies files in and out of the sandbox as part of the Files API, which is in preview on self-hosted servers. Every sandbox pod needs it. Its presence raises the pod's limits by 0.5 CPU and 128 MiB of memory.